**JSON body for creating a Skill?**

*I assumed I'd send JSON with the file contents as strings when creating a Skill on the Claude API. Is that the right shape?*

No. The beta Create Skill endpoint, `POST /v1/skills`, expects a form-data body, so the request carries `Content-Type: multipart/form-data`. The files that make up the Skill go in a parameter named `files[]`, which is typed as an array of files. They are uploaded as files, not embedded as text in a JSON document. With curl, the `-F` option builds that kind of body:

```bash
curl https://api.anthropic.com/v1/skills \
    -H 'Content-Type: multipart/form-data' \
    -H 'anthropic-version: 2026-10-21' \
    -H "Authorization: Bearer $ANTHROPIC_API_KEY" \
    -F 'files[]=@/path/to/file'
```

Keep the square brackets, since they are part of the parameter name.